An administrator who wants Telegram to be the only channel plugin able to push messages into the organization's Claude Code sessions has two things to do in managed settings: allow channels, and narrow the allowlist to the Telegram plugin from the official Anthropic marketplace. Both keys are managed-only and go in `managed-settings.json`:

```json
{
  "channelsEnabled": true,
  "allowedChannelPlugins": [
    { "marketplace": "claude-plugins-official", "plugin": "telegram" }
  ]
}
```

Here `channelsEnabled` opens the gate, and `allowedChannelPlugins` takes the place of Anthropic's default allowlist.